Priya runs a code-review service built on the Claude Agent SDK, and every job gets its own Docker container. A colleague asks whether a bug in the server's operating system could let code break out of one. It could. A standard container shares the host kernel, so each system call (a program's request to the kernel) made inside it goes directly to the kernel that runs the host, and a kernel vulnerability could allow container escape.

gVisor is the isolation option aimed at this gap. It intercepts system calls in userspace before they reach the host kernel, and its own compatibility layer handles most of them without involving the real kernel. Priya can keep Docker, install gVisor's `runsc` runtime, register it with the Docker daemon, and start her agent with `docker run --runtime=runsc agent-image`. The same approach applies to Claude Code running in a container.